A Java application can keep its Claude API key, auth token and base URL out of its code. The values go in the environment variables `ANTHROPIC_API_KEY`, `ANTHROPIC_AUTH_TOKEN` and `ANTHROPIC_BASE_URL`, or in their system property counterparts `anthropic.apiKey`, `anthropic.authToken` and `anthropic.baseUrl`. One call in the Anthropic Java SDK picks them up and creates the client:

```java
AnthropicClient client = AnthropicOkHttpClient.fromEnv();
```

The method that does this is `fromEnv()` on `AnthropicOkHttpClient`.